**Four causes of `ToolsetUsageError`**

`ToolsetUsageError` comes from the beta browser toolset in Anthropic's Python and TypeScript SDKs in these situations:

- A configuration error
- A misuse of the SDK during a call
- A call made after `close`
- Any exception from the driver's state report, `_browser_state` (TypeScript: `browserState`), even a `ToolError`

The tool runner, which can run the agentic loop for you, doesn't catch it. Neither does `tool_result` (TypeScript: `toolResult`). The error reaches whichever code called them.